Among the many claims recorded during a `/math-proof:siege` run (a skill in the math-proof plugin), the judge sub-agent has to mark which one is the headline target and which lines certify its proof. The target is identified by a tag placed immediately after the status word, giving "OPEN: [GOAL] …" or "PROVED: [GOAL] …". Certification takes a PROVED line of its own, stating that an independent verify query checked a complete written chain of proof, giving that query's locator (the stem of its result file), and pointing to the certified goal as "#N" or "entry N". That certifying line carries the [AUDIT] tag.